Download Code Artifact Version Content is the endpoint in Anthropic's Compliance API that streams the content of one version of an Artifact (a page, site or document made with Claude products or Anthropic's built-in Artifact types). The content is the response body itself, and it arrives in chunks with no `Content-Length` header. The path takes both an Artifact ID and a version ID:

```
GET /v1/compliance/apps/code/artifacts/{artifact_id}/versions/{version_id}
```